**Q: What do I say to get claude-md-improver to kick in, and which tools does it use?**

The description of the claude-md-improver skill, part of the CLAUDE.md Management plugin in anthropics/claude-plugins-official, says to use it when a user asks to check, audit, update, improve or fix CLAUDE.md files, the files that give Claude Code its project context. It also applies when the user mentions "CLAUDE.md maintenance" or "project memory optimization". The plugin's README gives two sample requests:

```
"audit my CLAUDE.md files"
"check if my CLAUDE.md is up to date"
```

Five tools are listed in the skill's front matter:

```
tools: Read, Glob, Grep, Bash, Edit
```

Edit is the one it uses to apply changes after the user approves them.